**Q: Lyrenth plugin tools: which ones are there?**

There are three: `read_url`, `read_urls` and `check_usage`. Lyrenth is a Claude marketplace plugin that turns public URLs into AIDocuments, meaning clean Markdown with title, description and structure and without navigation or boilerplate. Two of the tools do the reading, and the third reports on your Lyrenth account.

- `read_url` reads one page.
- `read_urls` batches up to 20 URLs in a single call and isolates errors per URL.
- `check_usage` reports your plan tier, credits used, credits remaining and the reset date.